Fallbacks came to Anthropic's command-line tool in two forms on 2026-06-09. Server-side fallbacks on refusal arrived together with two models, `claude-fable-5` and `claude-mythos-5`. A client-side fallbacks middleware was provided for the case where an API provider lacks support for server-side fallbacks. Both forms, and both models, were part of version 1.11.0 of the `ant` CLI.